Compaction, the beta `compact_20260112` context-management edit on the Claude API, has a trigger floor of 50K. An agent loop whose context never gets near that size can include the edit in its requests, and the edit arms, but it never fires. The Claude Cookbook's cost-optimization guide (August 9, 2026) showed this with a claims agent whose context peaked at about 15K: enabling compaction left cost at $0.0505 and $0.0502 per task, essentially the same as the roughly $0.050 configuration without it.